**I'm new to the Anthropic Terraform provider and want to attach a CA certificate to my tunnel. What do I have to fill in?**

Use the `anthropic_beta_tunnel_certificate` resource. It has two required String arguments, `ca_certificate_pem` and `tunnel_id`, plus one optional argument, `betas`. A typical configuration points `tunnel_id` at the `id` of an `anthropic_beta_tunnel` resource and supplies the PEM text through a variable:

```terraform
variable "tunnel_ca_pem" {
  type        = string
  description = "PEM of the CA certificate that your gateway's server certificate chains to."
}

resource "anthropic_beta_tunnel_certificate" "example_beta_tunnel_certificate" {
  tunnel_id          = anthropic_beta_tunnel.example_beta_tunnel.id
  ca_certificate_pem = var.tunnel_ca_pem

  lifecycle {
    create_before_destroy = true
  }
}
```

The `lifecycle` block makes Terraform register a new certificate before archiving the old one when the certificate changes.